"Predefined values only" is one of two Allowed values options for project tags, the Claude Enterprise beta feature that labels projects with codes for spend reporting; the other option is "Any value." A predefined list limits what users can pick for a tag such as `cost_code`. It is not validation: Claude doesn't check tag values, and they aren't compared against the organization's finance systems.